# Troubleshooting: data is missing after a Claude Desktop on 3P import

These entries apply to Claude Desktop on third-party (3P) with `enabled` on under `claudeAiImport`, after a user imports an export file from another device.

**Only sessions arrived, with their projects and attached files.**
The user didn't confirm ownership of the file. Claude Desktop can't verify who made an export, so it asks the user to confirm that the file is their own. Without that confirmation, the import brings only the sessions, plus the projects and attached files that those sessions use.

**A Code session or Code scheduled task is absent.**
The import includes one only if the new device trusts its folder. A Code session that the user started without choosing a folder has a private folder. The new device normally doesn't trust that folder, so the session is left out.

**A project or task has no connected folders.**
This is expected, because the import doesn't connect folders to projects or tasks.

**Some memory didn't come across.**
Check whether it was paused. Paused memory is in the export file, but the import skips it. Claude uses the memory that does import right away, including when scheduled tasks run.

**An app preference kept the new device's value.**
The preferences that apply right away are the ones that the user hasn't set on the new device.

**A local MCP server fails or ignores a limit.**
The export carries the names of the server's environment variables and none of their values. Until the user enters the values, the server might not work, or it might run without a limit that the user set in a variable.

**No local MCP servers were offered.**
With `isLocalDevMcpEnabled` set to `false`, local MCP servers stay out of both the export and the import.